Claude Code sign-ins with a Claude Console account are attributed to the member in the Usage and Cost Analytics API (beta): the `actor` dimension is that member regardless of the sign-in method. The `api_key_id` dimension varies. Where Claude Code creates an API key at sign-in, `api_key_id` contains the ID of that key, which lives in the Claude Code workspace. Following a sign-in without an API key, it is `null`.